Rosa manages endpoints for a logistics company and is drafting the settings for the desktop rollout. She has filled in the Google Cloud region and the sign-in details, and she assumes the list is complete. One required item is still missing: the app has to be told which models to offer. A deployment of Claude Desktop on 3P with Google Cloud's Agent Platform (formerly Vertex AI) must also set `inferenceModels`, and its value is a list of publisher model IDs. One example of such an ID is `claude-sonnet-5`.

Credential settings such as `inferenceVertexCredentialsFile` or the OAuth client keys cover how the app authenticates, and `inferenceVertexRegion` names the GCP region where the Claude models are deployed. None of them replaces the model list, so Rosa adds `inferenceModels` with `claude-sonnet-5` in it before she pushes the configuration.